The Claude Desktop for Linux beta has Claude Code, Claude Cowork, and Chat all available at launch. Two features are absent. Computer Use is not yet available on Linux, and Anthropic says it is coming soon. Dictation is also not available in this release of the Linux app.